**Two restarts after changing the stream idle timeout**

A new stream idle timeout reaches developers through two restarts done in sequence. The administrator begins with the Claude apps gateway, which picks up the edited configuration file when it starts again. Developers follow by restarting Claude Code to get the setting. This sequence comes after any edit that adds `CLAUDE_STREAM_IDLE_TIMEOUT_MS` to the `env` entry of a policy in `gateway.yaml`.